A museum had Claude draft catalog captions for its collection in one large background job. Six weeks later, the developer returns to fetch the captions for a new exhibit page. The job is still listed, but its output can't be downloaded.

This is how retention works in the Message Batches API, the Claude Platform feature that processes many Messages API requests asynchronously. Results of a Message Batch are available for 29 days after the batch is created. After that, the batch can still be viewed, but its results are no longer available for download.

The 29 days count from creation of the batch. The museum's pipeline should download the results once processing has ended and save them in its own database, which then serves later needs such as the exhibit page.